Slack users can reach Claude without leaving their workspace, either by tagging it in threads or by chatting in the AI assistant header from whichever channel or conversation is open. Responses and research improve with workspace context, which Claude gathers by searching channels, direct messages and shared files once Slack has been connected to Claude. The Anthropic product that puts Claude in Slack is Claude Tag.